**Q: I'm keen to get going with Claude on my research. My plan was to upload everything from my project folder on day one and figure out the rest later. Is there a step I'm missing?**

There is, according to AI Fluency for Scientists, the beta course on Claude Academy. Its opening part, "Lay the groundwork," advises doing two things before you give an AI your work. One is to develop a plan for how you will collaborate with it. The other is to decide what data you feel comfortable sharing with it. By the end of that part, you should understand different approaches to collaborating with AI and have your own rules for what you want to share.